**Questions about the GitHub identity for Claude Code GitHub Actions on a cloud provider**

*Why does the action need a GitHub identity?*
The Claude Code GitHub Action pushes commits and posts comments, and it does both through a GitHub identity. When inference runs through Amazon Bedrock, Google Cloud's Agent Platform, or Microsoft Foundry, you choose which identity that is.

*What are the options?*
There are three: the official Claude GitHub App, a custom GitHub App that you register yourself, and GitHub's automatic `GITHUB_TOKEN`. If the official app is already installed on the repository, you can move straight on to cloud authentication.

*What is the catch with `GITHUB_TOKEN`?*
It spares you from creating or installing an app, but GitHub doesn't trigger your CI workflows on commits made with it.

*When is a custom app worth creating?*
Create one when you want to grant only the three permissions that the action uses, rather than the official app's full set.

*How is the custom app registered?*
Disable webhooks, since this integration doesn't use them. Then grant three repository permissions, each as read and write: Contents, Issues, and Pull requests.

*What happens after registration?*
Generate a private key and keep the `.pem` file that downloads. Note the App ID, which appears on the app's settings page. Install the app on the repository where the action runs. The ID goes into the `APP_ID` repository secret and the contents of the `.pem` file go into `APP_PRIVATE_KEY`, in addition to the secrets for your cloud provider.